**Onboarding memo: how our team takes a feature through Claude Design**

Claude Design turns a described feature into a prototype made of artboards, one for each screen. Our process has four stages, each led by a role.

**Product manager, at the start.** Describe the feature to Claude in a conversation, for instance a notification center with filtering and bulk actions.

**Designer.** Claude produces a first prototype from the organization's design system, which holds our colors, type and components. Refine it on the artboards. If you built a design system earlier at claude.ai/design, the standalone version of Claude Design, you won't find it in the + > Design system menu yet. Migrate it from the Artifacts page first.

**Product manager and team, in review.** The PM shares the design for an async review. Teammates play the prototype and leave comments.

**Engineer.** Open the design in Claude Code and ask Claude to implement it.

Before that last stage begins, someone asks Claude for the empty, error and loading states. The same person asks how the screen copes with very little data and with much more than we expect.

**A variation for engineers who design in Claude Code.** You can ask for a prototype from a Claude Code session inside the repository. In that case, remain in the same session and ask Claude to build what it designed. To pick the work up on another day, find the design in Artifacts and use the button beside Share, which reopens the session that created it.